`/v1/agents`, `/v1/sessions`, and `/v1/environments` are the endpoints to which the data handling status of Claude Managed Agents (beta) applies. That status has two parts. Managed Agents is not eligible for zero data retention (ZDR), except for self-hosted Managed Agents under Legacy ZDR, where self-hosted means sandboxes running on your own infrastructure. It is also not eligible for HIPAA.